**Who can create MCP tunnels in the Claude Console? I can see them but that's it.**

Creating MCP tunnels is a permission of the Admin role. Being able to see them is much more widely shared: the User, Claude Code User, Limited Developer, Developer, and Billing roles can all view MCP tunnels in the Claude Console. Admins can view them as well, because an Admin can perform all actions available to the User, Developer, and Billing roles.

Visibility therefore doesn't mean you can make one. Even the Developer role, which manages API keys, webhook endpoints, vaults, and credentials, has only view permission for MCP tunnels. Ask an Admin in your organization to create the tunnel you need.